**Unsupported use cases in Anthropic's connector directory**

Unsupported use cases are the purposes that Anthropic's directory doesn't accept for an MCP connector. Connectors aren't accepted if they do either of the following:

- Transfer money, cryptocurrency, or other financial assets
- Generate images, video, or audio through AI models

Design tools are treated differently from AI media generation: a connector that produces diagrams, charts, or UI mockups is allowed in the directory.